**Starting a document-review bot on the Claude API. Users discuss one file for many turns. URL, base64 or file ID?**

Choose `file_id` or base64, and use it from the very first request. With preserved thinking, the API checks that everything before a replayed `thinking` block is unchanged, and for images and documents it compares bytes. A `url` source is a risk across turns because the bytes may later differ from the first fetch, which is diagnosed as `media_content_changed`.

Timing matters here. Starting with a URL and converting later doesn't solve the problem, because switching an earlier block away from a `url` source is itself an edit to the history. Make the decision before the conversation begins.